Model support for async tools, the stable Claude Messages API feature for sending a slow tool's result later, covers these IDs, although each platform offers its own subset:

- Fable: `claude-fable-5-2`, `claude-fable-5-1`, `claude-fable-5`
- Mythos: `claude-mythos-5-2`, `claude-mythos-5-1`, `claude-mythos-5`
- Opus: `claude-opus-5-6`, `claude-opus-5-5`, `claude-opus-5`, `claude-opus-4-8`
- Sonnet: `claude-sonnet-5-6`, `claude-sonnet-5-5`, `claude-sonnet-5`
- Haiku: `claude-haiku-5-5`